A moving company's estimator agent prices hundreds of household inventories at once, and each worker asks the company's server for a truck rate. The developer queues these requests and sends the answers once the session reports that it needs input. The queue grows and that report doesn't come.

The agent is running a dynamic workflow run in Claude Managed Agents (beta), a job spread across many threads in one session. While the run's other threads are working, the session stays `running` and emits no `session.status_idle`, so a `requires_action` idle is the wrong trigger. The trigger is the tool-use event itself, handled on arrival. In Python:

```python
TOOL_USE_TYPES = {
    "agent.tool_use",
    "agent.mcp_tool_use",
    "agent.custom_tool_use",
}

def is_tool_call(event_type):
    return event_type in TOOL_USE_TYPES
```

When such an event needs the client, the rate goes back immediately instead of into the queue.